When a Managed Agents agent on Amazon Bedrock names exactly which tools' results may supply URLs for fetching, the allow list runs from 1 to 128 uniquely named entries. Leaving it empty does not work: such a list is rejected, and "none" covers the case where no tool's results are allowed. In the Anthropic Terraform provider, the `anthropic_beta_bedrock_agent` data source exposes this allow list as a read-only attribute, `tools`, inside the `only` variant of `server_tool_results`:

```text
tools.agent_toolset_20260401.configs.web_fetch.url_sources.server_tool_results.only.tools
```